**Handing specialized work to another agent**

Some requests to a general-purpose agent belong with a specialist, such as a question about the financial impact of hiring five engineers. The Claude Agent SDK handles this through subagents, each equipped with separate instructions, tools and expertise for its domain. The main agent does not have to carry out the specialized task itself; it delegates the work. The mechanism for that delegation is the Agent tool, which was called `Task` in versions earlier than claude-agent-sdk 0.2 and still answers to the old name. A Python project turns it on by listing `"Agent"` among the `allowed_tools` of its `ClaudeAgentOptions`.